**Who issued it, for whom, and for how long**

Before trusting a login from signing in with Claude (Beta Service), an app must validate the signed JWT it received, the ID token. The issuer, `https://identity.anthropic.com/users`, is found in `iss`, and the app's own client ID is in `aud`. The token expires 10 minutes after issue: `iat` records when it was issued, `exp` when it expires, and `nbf` the moment before which it isn't valid. Each token's unique identifier is `jti`. Expect a shorter claim list when the token comes from a refresh.